**Q: The `Model` field in the Anthropic Go SDK has type `anthropic.Model`. Surely I need a conversion or an SDK upgrade before I can name a new model?**

Neither is required. `anthropic.Model` is an alias for `string`, so you write the model's plain id straight into the field:

```go
params := anthropic.MessageNewParams{
    Model:     "claude-opus-5-6",
    MaxTokens: 16000,
    Messages: []anthropic.MessageParam{
        anthropic.NewUserMessage(anthropic.NewTextBlock("Name three rivers in Spain.")),
    },
}
```

Here `"claude-opus-5-6"` selects Claude Opus 5.6. A string id works for every model on every version of the Go SDK, which means the release you already have can address a newly launched Claude model once you know its id.